**Q: I drafted a grading rubric for the eval of our Claude support bot, and the app's owner has to approve it. Should I just send the final list of criteria?**

Send more than the final list. A rubric is the set of criteria that a grader applies to each output, and a proposal for one should show two groups: the criteria you included, and the ones you considered and left out, with a line explaining why. The owner can then pull a rejected criterion back in if it matters to them. Without that second group, they are left wondering whether you thought of something and dismissed it or never thought of it at all.